One system card serves both Claude Fable 5.2 and Claude Mythos 5.2. It reports Anthropic's safety evaluations and deployment decisions for the two models, and it is published at https://www.anthropic.com/document/claude-fable-5-2-mythos-5-2-system-card. Claude Mythos 5.2 offers the same capabilities as Claude Fable 5.2, but only to organizations verified through Anthropic's verification programs, such as the Cyber Verification Program.